Sign-in for the console on a self-hosted Claude Managed Agents server depends on the application registered for terminal login. That is the native ("public") application in the identity provider that developers use through `cma-server-admin login`, and which the issuer entry in the settings file names in `login_client_id`. The console signs people in through this same application. Having the application in place leaves the job incomplete, because the console's own sign-in setup must still be finished.